**Getting standardized output from a plugin command**

When output should have a standard form, such as documentation for each component of a project, a Claude Code plugin can ship a template file and have a command load it. In Anthropic's example, the frontmatter declares `argument-hint: [component-name]`, and the body references the template from the plugin directory before requesting documentation for the `$1` component in that structure:

```markdown
Template: @${CLAUDE_PLUGIN_ROOT}/templates/component-docs.md
```

The plugin-features reference in the plugin-dev plugin's command-development skill lists this as Pattern 2, "Template-Based Generation".